Half the stops logged on a packaging line last night were labelled "Other," and the rest used labels that vary from shift to shift. The continuous-improvement engineer who reads the downtime ranking wonders whether these will be tidied up before the report reaches her.

In the Claude for Manufacturing plugin from Anthropic, the `daily-production-report` skill takes a different line. Reason codes are the labels attached to downtime events. When they are inconsistent or heavily "Other," the skill tells Claude to report the coverage problem. Its reasoning is short: "That is a finding of its own, not a data-cleaning task."

The engineer should therefore expect the morning report, which ranks downtime both by minutes and by frequency, to state that reason-code coverage is poor, and she can raise that finding in the production meeting.